On Claude Platform, Enterprise Frontier Safeguards (EFS) operates at the workspace level. EFS is a beta form of Zero Data Retention for eligible organizations, and from the point it takes effect for a workspace, it applies to every request to every model there. It isn't applied model by model or request by request. The coverage concerns Messages API requests. Data that platform features store for their own use falls outside it, even inside a Messages API request; code execution containers, Files API uploads, Batch API results, and Claude Managed Agents sessions are examples.